A client that needs to catch every built-in tool call's result in a session thread cannot watch for just one event type when it uses the Claude API's beta endpoints for Amazon Bedrock. Whether it lists the thread's events with List Session Thread Events or streams them with Stream Session Thread Events, such a result can show up in either of two forms. The beta reference therefore says to handle both of these event types:

```
user.tool_result
agent.tool_result
```